**Deciding which model `opus` or `sonnet` means**

When Claude Desktop v19.39161.7 (2026-12-21) switched `opus` to Opus 5.6 and `sonnet` to Sonnet 5.6 for most third-party setups, administrators kept a way to make the choice themselves. A deployment whose model list contained nothing but older versions was left unaffected by the switch. To choose the model behind either name, an administrator went to an entry in the `inferenceModels` list and set `anthropicFamilyTier` on it.